**I wrapped my Claude Managed Agents stream reader in try/catch and reopen the stream whenever it throws. Is that enough error handling for a TypeScript client?**

That covers one of two cases. A stream from `client.beta.sessions.events.stream(session.id)` (beta) can fail, which your `catch` handles, but it can also end with no error while the agent's turn is still going. In the second case the `for await` loop simply exits and no retry fires.

Base the decision on what you have read instead. Track whether you saw the status event that ends the turn: `session.status_idle` with a `stop_reason.type` other than `requires_action`, or `session.status_terminated`. Until one of those arrives, reconnect, whether the stream threw or closed quietly.